A developer building a document-review agent wants to know what preparation comes before the first marked edit is written into a Word file. In the resume-generator demo of anthropics/claude-agent-sdk-demos, the docx skill sets this out as step 3 of its tracked changes workflow.

Reading comes first and is mandatory. Claude must read `ooxml.md`, about 600 lines covering the Document library API and XML patterns, from start to finish and never with range limits. It pays special attention to the "Document Library" and "Tracked Change Patterns" sections.

Next, Claude unpacks the document into a directory:

```bash
python ooxml/scripts/unpack.py <file.docx> <dir>
```

The unpack script suggests an RSID, an identifier of the kind seen in the attribute `w:rsidR="00AB12CD"`, to use for the tracked changes. Claude copies it for step 4b, where the editing script is created and run.